**Pairing session: input files for a slide-summary eval in hillclimb**

Two developers are writing the `state.json` (hillclimb state schema v2) from which their eval's `report.html` is rendered. Each test case gives the model a slide deck and a chart.

**Ines:** The deck is input, so where does it go?

**Tomas:** In `attachments` on the `Example`, the row for that case. That field is an `Attachment[]` of input artifacts, and the transcript view shows them above the first user turn.

```json
"attachments": [
  { "kind": "file", "ref": "inputs/q3-deck.pptx" },
  { "ref": "inputs/revenue.svg", "alt": "Revenue by quarter" }
]
```

**Ines:** You gave the chart no `kind`.

**Tomas:** It's inferred from `ref` when omitted. `ref` is the one mandatory field, and it accepts a path relative to the flow root, a `data:` URI or a URL. `alt` is optional too.

**Ines:** Will the deck preview?

**Tomas:** No. Kind `file` covers pptx, docx and anything else without a kind of its own, and it shows as a download/open chip, the same as `url`. The chart renders inline, as `svg` and `image` do. If we add speaker notes as `text`, they go in a `<pre>` block, like `json` and `code`. Every kind has a Hide/Show toggle.

**Ines:** Some of our chart images are 3 MB.

**Tomas:** Those become download chips. The build inlines a path as a `data:` URI only when the file is under 2 MB.

**Ines:** And the screenshot of each run's output?

**Tomas:** That belongs to the rep, meaning one repetition of a variant on the case. Set `attachment`, singular, on its `RepResult` to a plain string with the screenshot's relative path.